Packing checklists for every product at a camping gear rental company have been generated in bulk by Claude, and the run shows as ended. The developer now has to get them out and handle them one by one.

For the Message Batches API, the Java SDK delivers results as a stream. Calling `client.messages().batches().resultsStreaming(batch.id())` returns a `com.anthropic.core.http.StreamResponse<MessageBatchIndividualResponse>`, in which each element is the response to a single request. It is declared in a try-with-resources statement and consumed through `results.stream()`:

```java
import com.anthropic.core.http.StreamResponse;
import com.anthropic.models.messages.batches.MessageBatchIndividualResponse;

try (StreamResponse<MessageBatchIndividualResponse> results =
        client.messages().batches().resultsStreaming(batch.id())) {
    results.stream().forEach(response ->
        System.out.println(response.customId()));
}
```

The body of `forEach` is where each checklist gets saved. Responses come in any order, so `response.customId()` decides which product a checklist belongs to.